A reporter who covers small business software is writing about AI tools for bookkeeping. He needs to know whether Intuit had ever let an outside AI product work in its customers' core accounting records before, and whose word he would be citing.

The claim comes from Anthropic. In announcing the QuickBooks in Claude plugin on December 8, 2026, Anthropic wrote: "This is the first time Intuit has made it possible for its customers to work directly in their general ledger through an AI partner." The general ledger is the master record of a business's transactions. The plugin, built in partnership with Intuit, adds read and write access to that ledger, while the earlier QuickBooks connector covers reports, invoicing, and payroll lookups. The reporter can attribute the "first time" statement to Anthropic's announcement of that date.